**One list becomes two after a snippet**

A bulleted list from Claude Opus 5.6 sometimes breaks in the middle: a bullet ends with a code block or quote, the block isn't indented, and the list splits at that point. Messages that the model wrote through a tool showed this most in Anthropic's testing. The splitting ended there once the system prompt told the model to indent any quote or code block under the bullet it belongs to. That one-sentence instruction is Anthropic's sample text for keeping blocks under their bullets.